**Q: Claude Sonnet 5 over-explains things in my app. I've been stacking "don't do X" rules in the prompt, since I assumed prohibitions were the strongest tool. Is there a better way?**

Prohibitions tend to be the weaker option. With Claude Sonnet 5, positive examples that show the appropriate level of concision are generally more effective than negative examples or instructions about what not to do.

For a general reduction in verbosity, start with a direct instruction in your prompt:

```text
Provide concise, focused responses. Skip non-essential context, and keep examples minimal.
```

If a particular pattern such as over-explaining persists, add further instructions aimed at that pattern. Including a sample answer written at the length you want shows Claude Sonnet 5 how to communicate, instead of only listing what to avoid.